**The redirect address for Claude Code gateway sign-in**

The redirect address is where an identity provider sends developers after they sign in to an LLM gateway with a company account, which Claude Code supports from v2.1.347. For Microsoft Entra ID, it is `http://127.0.0.1/gateway-sign-in/callback`, added under **Mobile and desktop applications**. Should the portal refuse it, the address goes in the app manifest as a redirect URI for a public client. For Okta, or another provider that requires an exact port, the administrator picks a port and includes it, as in `http://127.0.0.1:53180/gateway-sign-in/callback`.